**Our users can toggle a "stronger advisor" setting in the middle of a chat. Anything we should prepare for?**

Two things. First, result shapes. The Messages API advisor tool (beta header `advisor-tool-2026-03-01`) returns plaintext `advisor_result` content from advisors such as Claude Sonnet 5 or Claude Opus 4.8, and encrypted `advisor_redacted_result` content from advisors such as `claude-opus-5-6`. A chat that changes advisors can hold both, so branch on `content.type` and send every block back unchanged.

Second, the advisor's `model` is part of the tool definition, which makes the toggle an edit to `tools`. That edit needs extra care when the conversation contains thinking blocks, so review the multi-turn rules for that case before shipping. The new advisor must also form a valid pair with the executor model.